**Q: If I reuse the same `anthropic.Anthropic()` client across calls, it remembers the chat for me, right?**

A: It doesn't. The Claude Messages API is stateless, which means a request is answered from what that request contains. Reusing a client from the Anthropic Python SDK carries no earlier turns forward. To continue a conversation, send the full history in `messages` every time:

```python
import anthropic

client = anthropic.Anthropic()
response = client.messages.create(
    model="claude-opus-5-6",
    max_tokens=1024,
    messages=[
        {"role": "user", "content": "I'm planning a trip to Lisbon."},
        {"role": "assistant", "content": "Nice choice. How long will you stay?"},
        {"role": "user", "content": "Four days. What should I see first?"},
    ],
)
```

There is one exception to resending everything: using a message thread. Without one, your application stores the earlier turns and includes them in each request.